**Reading the end of the message**

Lena, a freelance web developer, has a long token that Claude Code won't send, and she can't tell where in it the fault lies. The full message answers that:

```text
Invalid auth token · Fix external auth token · Invalid Authorization header value from ANTHROPIC_AUTH_TOKEN: it contains a line break at character 41 (120 characters on 2 lines).
```

In Claude Code's invalid header messages, the text after the second `·` describes the problem. Here it names the header, `Authorization`, and the variable, `ANTHROPIC_AUTH_TOKEN`. It also gives the fault, a line break, which HTTP headers can't carry. Positions count characters starting at one, so Lena looks at the 41st character of a 120-character value spread over two lines.

Her token does not appear in the description. Claude Code builds it from fixed phrases and character counts, so it never includes the value itself.